When a Zoom Meeting SDK app on iOS fails, there are four areas to consider: signature data that has expired or does not match, a role/host-token mismatch in the start flow, an interruption to the app lifecycle, and delegate registration left incomplete before meeting transitions. These four are listed under "Failure Domains" in the iOS lifecycle workflow guide of the Zoom plugin, a partner-built Claude plugin kept in the anthropics/knowledge-work-plugins repository.